**Claude Code on the web: watching a GitHub pull request**

Claude Code on the web has cloud sessions that can watch a GitHub pull request. With Claude Code 2.1.359, released January 5, 2027, Claude in those sessions began usually hearing within seconds that the pull request's checks have passed. Before that release, the news could take up to three minutes to arrive. The faster timing is the usual case and not a guarantee for every pull request.